Noor is coding the catalogue screen of an agent app. She knows that some workflows live inside other workflows' folders, so she searches the server's response for a parent or children field to build a tree from. She finds none.

There is none to find. Under SEP-2640, the Model Context Protocol (MCP) Skills Extension (created 2026-04-23, status Final), publication of nested skills is flat. A skill is a directory with a `SKILL.md`, and a nested skill sits in a descendant directory of another. It is published like any other skill: through its own `skills/list` entry, or by explicit reference. Its entry is ordinary, and nothing in the listing marks nesting. The `uri` merely shares a path prefix with the enclosing skill's:

```
skill://acme/billing/refunds/SKILL.md
skill://acme/billing/refunds/chargebacks/SKILL.md
```

Noor should handle the two as separate entries. A nested skill published only by explicit reference has no entry in the listing.